An asset entry in the register template of the `/ip-legal:portfolio` skill (Anthropic's claude-for-legal repository) has a `type` of trademark, patent, copyright, design or domain. The trademark example lists five `status` values. Entries also record jurisdiction, mark or title, record owner, application and registration numbers, key dates, `docket_id` (the IP management system ID), `outside_counsel`, `business_owner` and notes.

```yaml
  - id: "TM-US-001"
    type: "trademark"     # trademark / patent / copyright / design / domain
    jurisdiction: "US"
    status: "registered"  # pending / registered / lapsed / abandoned / cancelled
```